After a reorganization at an architecture firm, Mireille has a spreadsheet of team IDs from the firm's Claude organization. Some teams need inspecting, some need changes, and two no longer exist and should go. She wants one Python script for all three jobs.

In the Anthropic Python SDK, those teams are RBAC (role-based access control) groups, handled by beta methods that act on /v1/organizations/rbac_groups/{rbac_group_id}. `retrieve(rbac_group_id)` reads a group with GET, and `update(rbac_group_id, **params)` changes it with POST. Both return a `BetaRBACGroup`. `delete(rbac_group_id)` removes the group with DELETE and returns a different type, `BetaDeletedRBACGroup`. Of the three, only `update` accepts extra keyword parameters, shown as `params`; `client` is the SDK client.

```python
group = client.beta.organization.rbac_groups.retrieve(rbac_group_id)
group = client.beta.organization.rbac_groups.update(rbac_group_id, **params)
deleted = client.beta.organization.rbac_groups.delete(rbac_group_id)
```